**Re-run**, on the **Claude Code Review** check run in GitHub, runs Claude's Code Review again. Click it after a review fails or times out, or after a push where Code Review kept the earlier result instead of reviewing anew. It works only on pull requests from a branch in the same repository. When a review's session was interrupted, Code Review retries it once automatically, and the check run's summary says when that retry is happening.